Over coffee, two developers of a crossword-generating app disagree about what happens when their agent finishes a puzzle. One pictures the conversation evaporating as soon as the grid is delivered. The other thinks a record lingers, and they want the answer before designing a "regenerate last week's puzzle" button.

The second developer is right. Their agent runs on Claude Managed Agents, a beta feature that requires the `managed-agents-2026-04-01` header, and each run happens inside a session. Sessions are stateful resources, and their transcripts persist until you delete them.

Claude Managed Agents is also not eligible for zero data retention (ZDR). A single exception exists: self-hosted Managed Agents under Legacy ZDR. The crossword app is not self-hosted, so the exception does not reach it. The pair design the button knowing that last week's transcript is still stored unless one of them has deleted it.